A client-side throttle for a weather-briefing app keeps one token bucket per location. The config has entries for "us", "global", "eu", and "asia", each filled with the full Claude API allowance, on the theory that every location is metered separately.

Two things in that config don't match Claude's data residency controls. First, the `inference_geo` parameter, which picks where model inference runs on Claude 4.6 and later models, has only two available values: `"us"` and `"global"`. The other two entries should be deleted. Second, rate limits are shared across all geos. A request sent with `"us"` and one sent with `"global"` count against the same limits, so spreading traffic between them adds no headroom.

The throttle should drop the per-location split and count `"us"` and `"global"` requests together against the same allowance.